**`network.tlsTerminate.handshakeTimeoutMs` in srt**

`network.tlsTerminate.handshakeTimeoutMs` sets how many milliseconds after its CONNECT a tunnel to be terminated has to finish its TLS handshake in Anthropic Sandbox Runtime (srt). It accepts an integer from 100 to 600000 and defaults to 10000. A tunnel that misses the deadline is closed, as is one whose client sends nothing, but a tunnel past its handshake is never timed out by it. This setting and `maxTunnels` are read at each CONNECT, so `updateConfig` changes them for later tunnels.